The `docx-js.md` tutorial in the resume-generator demo of anthropics/claude-agent-sdk-demos lists seven symbol character codes for the `docx` JavaScript library: `"2022"` (•), `"00A9"` (©), `"00AE"` (®), `"2122"` (™), `"00B0"` (°), `"F070"` (✓) and `"F0FC"` (✗). The same tutorial passes such a code to `SymbolRun` as `char`, for example for the copyright sign:

```javascript
new SymbolRun({ char: "00A9", font: "Arial" })
```